A JSON body with an `id`, a `name` and a `type` of `organization` is how the Claude API's reference example describes the organization behind an authenticated API key:

```json
{"id": "12345678-1234-5678-1234-567812345678", "name": "Organization Name", "type": "organization"}
```

Those three fields make up the whole sample body, which is shown with HTTP status 200. The call that produces it is the beta endpoint Get Current Organization, `GET /v1/organizations/me`, whose return type is `BetaOrganization`.